**Q: Setting up Entra sign-in inside Claude Desktop for Microsoft Foundry. It wants a tenant ID and a client ID. Where do those come from?**

They come from an application that you register in Microsoft Entra ID. In-app Entra ID sign-in for Claude Desktop on 3P (third-party) with Microsoft Foundry requires this registration. Open the Microsoft Entra admin center at https://entra.microsoft.com and go to **Identity → Applications → App registrations → New registration**.

Record two values from the registration: the **Directory (tenant) ID** and the **Application (client) ID**. They are distributed in the managed configuration as `inferenceFoundryTenantId` and `inferenceFoundryClientId`. The registration also needs its API permission and its **Authentication** settings completed for the sign-in flow you plan to use.